`DISABLE_PROMPT_CACHING` and `ENABLE_PROMPT_CACHING_1H` are optional environment variables that adjust prompt caching for Claude Code on Amazon Bedrock. The first disables caching. The second requests a 1-hour cache TTL (time to live) in place of the 5-minute default. Set whichever one you need:

```bash
export DISABLE_PROMPT_CACHING=1
```

```bash
export ENABLE_PROMPT_CACHING_1H=1
```

The 1-hour TTL is billed at a higher rate than the 5-minute default.